**Who on our team can unlink customers from the User profiles page?**

*Before I hand this to our support staff: can any Claude Console member do it?*

No. On the Claude Console User profiles page, only members with the Admin role see the **Unlink** action. The same restriction covers the three link statuses, so support staff without that role won't see whether a profile reads **Linked**, **Unlinked** or **Not linked** either.

For those who do see them in Claude Platform OAuth linked billing (beta), **Linked** means that the user profile has an active connection to the customer's Claude organization. **Unlinked** means that its connection has ended, and **Not linked** means that the profile was never linked.